The ClinicalTrials.gov connector for Claude suits clinical research coordinators, trial recruiters and research navigators. They use it to screen institutional patient populations for eligibility and to find recruiting studies for referral programs, with prompts like "Find recruiting Phase 3 diabetes trials with HbA1c eligibility criteria between 7-10% for our Boston research site". Principal investigators and site coordinators benefit as well: the connector helps them find collaborators at other institutions, see which sites are most active in a disease area and verify investigator track records.